# Worked Example: A Review Session with litigation-legal

Suppose an in-house counsel is reviewing a draft demand letter produced by the Litigation Counsel Plugin (litigation-legal) from Anthropic's claude-for-legal repository. Four things come up, and the plugin's conventions say how to handle each.

**1. A missing authority.** One paragraph ends with a marker of the form `[CITE: specific cite needed]`. This is a placeholder for a legal authority. Counsel fills it in or confirms it, and does so before the letter is sent.

**2. An unconfirmed fact.** Another sentence carries a marker of the form `[VERIFY: specific fact]`, which identifies a factual assertion that has not yet been confirmed to source. Counsel verifies the assertion before relying on it.

**3. An error in the record.** While checking that fact, counsel notices that an earlier entry in the related matter's `history.md`, the per-matter event log, is wrong. The past entry is not edited. Because matter history in the plugin is append-only, counsel notes the correction as a new entry.

**4. A default worth tuning.** The skill reports that its output used a default that should be tuned. Such notices are how the practice profile, the file of house settings at `~/.claude/plugins/config/claude-for-legal/litigation-legal/CLAUDE.md`, gets better with use. The profile is not static, and counsel can adjust it to reflect the house position.